**Q: Why no hours column in the claude-for-manufacturing geometry estimate?**

The plugin's contract excludes it deliberately. A geometry estimate, which describes a part as the plant would make it, carries no hours, no rates and no prices. Hours come later: the `quote-build` skill derives them from the estimate only after Gate 3.

The contract's stated reason is that hours derived from a model nobody has confirmed are "a guess with a decimal point." If the estimate grew an hours column, an unconfirmed model would be able to price a job. Leaving hours to `quote-build` after Gate 3 closes off that route.